One analysis may need a gene's variants from one database, drug interactions from a second and expression across cell types from a third. Claude can chain those steps in Anthropic's Claude Science because the app's Python database skills execute code instead of retrieving documents. Computational teams that want to check the query logic, pin a version, or add their own filters and output formats can do so, since every one of these skills is open source.